"Broken comparison, fix it" is the first draft of a comment on the eval for a SQL-query generator built on the Claude API. The grader, the code that scores each output, rejects correct queries whose keywords are lowercase.

Anthropic's eval health checklist recommends framing such a finding as an observation or suggestion instead of a verdict like "this is wrong". The finding states what was observed, why it might matter and one concrete change, and then the eval's owner decides. Openers such as "you might consider..." or "one thing that can cause trouble here is..." suit that shape.

The rewritten comment reads: "Something worth looking at is the exact-text comparison in the grader. Case 9 failed only because of lowercase keywords, which could understate the pass rate. You might consider normalising both queries before comparing." The owner chooses whether to adopt it.